`unavailable`, as a `cache_miss_reason` type, says that Claude API cache diagnostics could supply no diagnostic information for this request. The request was nevertheless processed normally. One situation that produces it is a very long conversation in which the divergence from the previous request lies beyond the comparison horizon, the limit of how far the comparison reaches. If the type shows up persistently, use the manual troubleshooting checks for prompt caching instead.